Testing on her own laptop, Chen started a mock gateway and had her settings service return its address as `http://localhost:8080`. Claude Desktop disregarded it. She switched to `https://` and then to `127.0.0.1`, with the same result. Her service is a bootstrap server, the HTTPS endpoint that returns a user's configuration as JSON, and the app ignores loopback hosts in any URL-valued key of its response. Loopback hosts are addresses that point back at the same machine: `127.0.0.1`, `localhost`, and `[::1]`. The scheme makes no difference, so adding HTTPS doesn't help. For a key such as `inferenceGatewayBaseUrl` to take effect from a bootstrap response, Chen has to return a URL whose host isn't loopback, such as `https://llm-gateway.example.corp`.